**Q: Where does ci-review get its settings? And what if I run it on my laptop?**

The Claude Security plugin's ci-review skill starts by reading a probe file, `.git/claude-security-probe.json`. That file supplies the run's settings, including `effort` (the scan's effort tier), `change_scan_effort`, `reports`, `branch_scan`, `pull_request.merge_base`, `fixes_only`, `suggest_patches` and `previous_findings`. A `change_scan_effort` of `high` counts as the user having typed `--change-scan-effort high`.

If the probe file is missing, the skill goes no further. It stops with a single line saying that the command is for the Claude Security plugin's GitHub Action and that the way to scan where you are is to type `/claude-security`.